To hand a Claude Managed Agents (beta) session a prompt and follow the reply, get the stream open before the message goes out, and begin reading after it has been sent. The prompt travels as a text block inside a `user.message` event. In the Python SDK the three stages are `client.beta.sessions.events.stream`, `client.beta.sessions.events.send` and `for event in stream:`.

```python
message = {
    "type": "user.message",
    "content": [{"type": "text", "text": "Save the first 10 primes to primes.txt"}],
}

with client.beta.sessions.events.stream(session.id) as stream:
    client.beta.sessions.events.send(session.id, events=[message])
    for event in stream:
        if event.type == "session.status_idle":
            break
```